**Respiro: a stress app that responds in the moment**

Respiro is an iOS app for science-backed stress management. Its creator, Kostiantyn Vlasenko of Ukraine, was a winner of the Claude Opus 4.6 Hackathon. Anthropic profiled him on claude.com on May 1, 2026, in "Day zero: founder stories," a series about the builders behind startups.

The app started from a gap that Vlasenko saw in the tools already available. By his account, existing stress management apps worked on a schedule and had no awareness of how he felt. "The existing apps could notify me to do some deep breathing at 10:00 PM or whatever. But they didn't understand that I'm stressed right now," he said. The idea for something different crystallized while he was on vacation in the mountains of western Ukraine.

Respiro does not wait for a set hour. It detects stress signals from a user's personal devices in real time, and it then intervenes with a guided mindful breathing exercise at the moments when the user needs it most. Box breathing is one such exercise. Vlasenko said that shortly before his interview with Anthropic, the app detected that he was nervous and suggested a short box breathing session.

At the time of the May 1, 2026 profile, Respiro was live on the Apple App Store and had hundreds of users. It ran on an architecture involving 15+ specialized subagents, which Vlasenko had built and orchestrated himself. He said that going from the initial idea to a full-featured version ready for the App Store took just under six weeks.